**A teammate told me resumption tokens are an Opus-only thing. Our pipeline runs on `claude-haiku-5-5`, so are we out of luck?**

Your teammate is mistaken, because `claude-haiku-5-5` is supported. Resumable Messages, the Claude Platform beta that uses the header `resumption-2026-10-08` and lets you continue a stopped turn with a resumption token, covers 14 models in five families:

- **Haiku:** `claude-haiku-5-5`
- **Sonnet:** `claude-sonnet-5-6`, `claude-sonnet-5-5`, `claude-sonnet-5`
- **Opus:** `claude-opus-5-6`, `claude-opus-5-5`, `claude-opus-5`, `claude-opus-4-8`
- **Fable:** `claude-fable-5-2`, `claude-fable-5-1`, `claude-fable-5`
- **Mythos:** `claude-mythos-5-2`, `claude-mythos-5-1`, `claude-mythos-5`

Compare the exact model ID that you send with this list instead of going by family name. Haiku has one supported entry, and `claude-opus-4-8` is the only listed model with a version number below 5.